If the Claude Managed Agents beta server refuses to start a workflow, the refusal is reported with the event type that also serves for errors of a run. On the stream of a session whose agent has dynamic workflows turned on, it shows up as `workflow_run.error`, with an `error` field (C#, Go: `Error`). Where no run was created, `workflow_run_id` has no ID to give: expect `null`, or `None` (Python), `nil` (Ruby), `Optional.empty()` (Java) or `""` (Go).